Liability, indemnity, termination and governing law still get a full review when the contract is a SaaS subscription. In Anthropic's claude-for-legal repository, the general playbook for the company's side of the deal applies in full, so Claude is instructed to begin by reading `~/.claude/plugins/config/claude-for-legal/commercial-legal/CLAUDE.md` and to carry out every standard check from the vendor-agreement-review skill. A SaaS-specific overlay, covering the terms that hurt most in subscription deals, is added on top of that standard playbook check. These instructions come from the commercial-legal plugin's saas-msa-review skill.